An astronomy club's observing-log assistant on Claude Fable 5.1 trims history differently in its two Python clients:

```python
web = messages[-N:]
mobile = messages[:1] + messages[-N:]
```

Both break preserved thinking, the Claude API's check that the conversation before a replayed `thinking` block is unchanged, and both carry the kind `blocks_removed`. What tells them apart is whether the first message survives.

The web client is a sliding window that drops the oldest turns whole. Its pattern is `rolling_truncation`, and the diff script `prefix_diff.py` prints `messages[0..k] removed`. The mobile client is keep-first truncation: a run of older turns disappears while `messages[0]` stays intact and the newest turns go out verbatim. Its pattern is `tail_kept`, shown as `messages[i..j] removed`. Keep-tail compaction can produce `tail_kept` too. Without the `compact-2026-09-04` beta, the retained turns' thinking cannot verify in either client.